**I do everything through `client.Messages` in C#. Where on that call do I say "try another model if this one refuses"?**

That setting belongs on a different call. Server-side refusal fallbacks, where the API has another model re-serve a declined request, are a beta feature. In the Anthropic C# SDK the `Fallbacks` property goes on the beta messages call, `client.Beta.Messages`, which uses the `MessageCreateParams` from `Anthropic.Models.Beta.Messages`. It has to be paired with the beta name:

```csharp
Fallbacks = new Default(),
Betas = ["server-side-fallback-2026-07-01"],
```

Check your platform before moving the call. Server-side fallbacks are documented only for the Claude API and Claude Models on Google Cloud (Anthropic managed). On other platforms, set a `BetaRefusalFallbackHandler` in the client's `Handlers`; a `claude-sonnet-5-5` request that sends `between_tools` can't use that handler.